# How to stream a response that includes compaction (Python SDK)

Threshold compaction is a beta capability of the Claude Messages API that writes a summary of older context, inside an ordinary request, when input tokens hit a threshold. A streaming client needs separate handling for the summary, because a `compaction` block does not arrive the way text does. Its sequence has three events: `content_block_start`, one `content_block_delta` that holds the entire summary, and `content_block_stop`. No partial pieces of the summary are sent along the way.

1. Open the stream with `client.beta.messages.stream`, passing the `compact-2026-01-12` beta and a `compact_20260112` edit.
2. On `content_block_start`, read the block type to see whether compaction has begun.
3. On `content_block_delta`, branch on `compaction_delta` versus `text_delta`.
4. After the loop, fetch the accumulated message and add it to the history.

```python
client = anthropic.Anthropic()
messages = [{"role": "user", "content": "Help me build a website"}]

with client.beta.messages.stream(
    betas=["compact-2026-01-12"],
    model="claude-opus-5-6",
    max_tokens=16000,
    messages=messages,
    context_management={"edits": [{"type": "compact_20260112"}]},
) as stream:
    for event in stream:
        match event.type:
            case "content_block_start":
                block = event.content_block
                match block.type:
                    case "compaction":
                        print("Compaction started...")
                    case "text":
                        print("Text response started...")

            case "content_block_delta":
                delta = event.delta
                match delta.type:
                    case "compaction_delta":
                        print(f"Compaction complete: {len(delta.content or '')} chars")
                    case "text_delta":
                        print(delta.text, end="", flush=True)

    message = stream.get_final_message()
    messages.append({"role": "assistant", "content": message.content})
```

The summary is read from `delta.content`, while text is read from `delta.text`. The `or ''` guard keeps `len` working if the content is empty or missing.

Ordering follows the response structure: when compaction triggers, the `compaction` block leads the assistant's content and blocks such as `text` come after it. Appending `message.content` in step 4 preserves that block for the next request, which needs it to continue on the shortened prompt.